The Batch API, which takes 50% off tokens for results delivered within 24 hours, stacks with most other cost-optimization levers on Claude Platform. Prompt caching is one case, since cached tokens get the batch discount too. There are three exceptions: batching does not combine with fast mode, with message threads, or with Claude Managed Agents sessions.